**Check for an existing `mcp-tunnel` directory before adding a host**

Before running `mkdir -p mcp-tunnel/config && cd mcp-tunnel` on a Docker Compose machine that is joining a Claude Enterprise MCP tunnel, find out whether the machine is already serving a tunnel stack from a directory with that name. If it is, carrying on under the same name would swap out the running stack's containers and might write over its files. The way around the collision is to give the new install another install name.